**Why `.env` is copied only after a script runs**

An upgraded Docker Compose stack of self-hosted Claude Managed Agents needs your existing database and volume names in `.env`, so the order of steps matters. With the old stack running, work from its Compose directory (where `docker-compose.yml` lives). Unpack the new archive with `tar -xzf`, record the names, and only then run `cp .env compose.config.yaml "$releases/<archive>/compose/"`, where `$releases` holds the archive's directory. Fix any failed command before touching the new files. The recording step is `sh "$releases/<archive>/compose/keep-names.sh"`.